A developer at a district technology office is testing Anthropic's math skill in two setups. In one, the finished check arrives as a slide deck; in the other, two files land in a folder. Step 5 (Output) of the `k12-check-for-understanding` skill explains the difference.

Step 5 happens in the same turn that Step 4, the item building, completes. Claude is told to read `references/output.md` in full first, then check whether its artifact tool can create an artifact from a published type and, if so, look at the type list. It takes the first case that applies. When Slides appears in the list, Claude reads `rendering/claude-artifact.md` and makes the check that way. When Slides isn't listed, or no such tool exists, Claude writes both files, the student check and the teacher guide, to `$OUTPUT_DIR`.